A translation agency's integration test makes the glossary server accept a request and never reply, then checks that the agent receives an error. The test harness gives up after two minutes, so the check fails on every run.

The code under test is a Python self-hosted worker for Claude Managed Agents (beta) that wraps the glossary's MCP server. Its MCP client sets no timeout. With the Python SDK, a call that hangs under those conditions becomes an error tool result only after 325 seconds, when the worker's tool call limit is reached. A two-minute test ends long before that backstop fires. The developer has two ways forward. He can let the test run past 325 seconds to observe the backstop, or he can set a timeout on the MCP client so that the hung call fails inside the test's window.